The support widget for a bakery chain's head office needs a short entry for staff whose Claude conversation keeps getting refused and who don't mind losing it. Its developer assumes one instruction will fit everyone, but staff use three apps.

Those refusals come from Inference hooks, a Claude Enterprise feature in which the organization's AI security server allows or denies each governed request. A denied message is resent with the rest of the conversation, so a server that evaluates the whole transcript keeps denying until that content is gone. The steps to continue depend on the app, and the entry needs one fresh-start line for each:

- In claude.ai, including Claude Desktop and the mobile apps, open a new chat.
- In Claude Code, run `/clear`.
- In Cowork, select **New task**. This is the option to choose when the denied content is in a file or an earlier message.